When a Claude Enterprise member finds no way to create a public artifact link, export a transcript from Claude Desktop, upload a file from a Claude Code session to their Claude account, or submit a rating, survey, bug report, or feedback, the HIPAA configuration explains it. While that setting is applied to place local Claude Code and Cowork sessions under the Business Associate Agreement (BAA), all artifact publishing and sharing is unavailable, and crash and error reports are not sent to third-party tools. An Owner has no setting that brings these back.